**A cron expression, a time zone and a prompt: timed runs in Managed Agents**

Timed agent runs in Claude Managed Agents (beta header `managed-agents-2026-04-01`) combine two pieces of a CreateDeployment request. The "what" is a `user.message` placed in `initial_events`. The "when" is a cron expression like `0 20 * * 5` together with a time zone name, wrapped in an object whose `type` is `"cron"`. That object is the deployment's `schedule`.

```json
{
  "name": "Weekly compliance scan",
  "agent": "agent_abc123",
  "environment_id": "env_abc123",
  "initial_events": [
    { "type": "user.message", "content": [{ "type": "text", "text": "Run the weekly compliance scan." }] }
  ],
  "schedule": { "type": "cron", "expression": "0 20 * * 5", "timezone": "America/New_York" }
}
```